# Decision Guide: Is Create Plugin Version the Right Way to Ship This Change?

Create Plugin Version (`POST /v1/organizations/plugins/{plugin_id}/versions`) in Claude's Plugins API uploads new files to an existing organization-owned Plugin. Four questions settle whether it fits.

**What kind of organization is it?** Only Claude Enterprise organizations have the Plugins API. For a Claude Platform (Claude Console) organization the endpoint is unavailable, and the same holds for any organization with HIPAA readiness enabled.

**Where do the Plugin's versions come from?** Uploading works when the Plugin sits in a `manual` marketplace. For a Plugin synchronized from a repository, the change belongs in the repository, which supplies its versions. Synchronized plugins also differ in how they report a version number: the `version` in the plugin's `marketplace.json` entry can stand in for the manifest's `version` in the `manifest_version` field of a `PluginVersion` object. That field is null for any version, uploaded or synchronized, that was stored before claude.ai started recording it in August 2026.

**Does the manifest keep the Plugin's name?** Each upload must include the manifest file `.claude-plugin/plugin.json`, and its `name` must equal the Plugin's existing `name`. An upload with a different manifest `name` does not meet the endpoint's requirements.

**Does the version add a skill to a Plugin in the organization's library marketplace?** If so, the new skill's name matters. A version that adds a skill named the same as an organization skill that this API does not list is refused with HTTP 409. The `error_code` is `skill_name_taken`, and `details.skill_name` holds the name that collided.